In most enterprises, say Anthropic's forward deployed engineers, nobody has written down how the work actually gets done, and what is written is often out of date. The knowledge lives with time-constrained people who do the job, so their hours must be used well. Clear standard operating procedures and articulated edge cases help, as do subject matter experts with dedicated review time, a single business DRI to resolve conflicting information, and session recordings that Claude can analyze. These are the conditions under which the "Discover the use case" step of their agent playbook goes fastest.